To learn how many input tokens an image or a PDF adds to a Claude API request, encode it as base64 first. An application that normally refers to its media with a `url` source or a `file` source in `image` and `document` blocks can keep doing so on the Messages API. Those two source types, however, get an `invalid_request_error` from the token counting endpoint, `messages/count_tokens`.